A data engineer named Tomasz quits and relaunches Claude Code whenever a conversation grows long. Sometimes that suits him, because he is switching to an unrelated task. Other times he loses decisions he still needs.

Claude Code has a separate command for each case. For the unrelated task, `/clear` wipes the conversation history and starts fresh, while project memory in `CLAUDE.md` stays in place. `/reset` and `/new` are aliases for it.

When he is midway through a job, `/compact` fits better. It summarizes the conversation so far, which frees up context, the space in which the model holds prompts, replies and files it has read. The command accepts optional focus instructions, so Tomasz can steer the summary:

```
/compact focus on the schema changes we agreed for the orders table
```